**`archive`, `delete` and `remove` under `client.organization()`**

The `archive` method in the Anthropic Rust SDK appears on federation rules, service accounts and workspaces, none of which has a `delete` method. It sends `POST` to the resource's ID path followed by `/archive` and returns the resource itself: `FederationRule`, `ServiceAccount` or `Workspace`. The `delete` method appears on invites, and `remove` appears on organization users and workspace members. Both `delete` and `remove` send an HTTP `DELETE`.

```rust
// POST /v1/organizations/workspaces/{workspace_id}/archive
// params: WorkspaceArchiveParams; awaiting returns Workspace
client.organization().workspaces().archive(params).await
```